**Q: I keep hearing that Claude can go off and use a web browser for you. Is that an actual thing, and what is it called?**

Yes. Some Claude products, Claude Duet among them, can work in a browser that Anthropic hosts and use it to complete tasks that a user directs them to do. Anthropic calls this agentic browser use. Two details define it: the browser is hosted by Anthropic, and the activity happens at a user's direction. The capability applies to some Claude products, not to every one of them. Website owners can recognize this traffic by the `Claude-Agent` token in the User-Agent header and by a published list of IP addresses, and they can decide whether to allow it.